A journal entry's description has to be clear and specific enough to serve audit purposes, and its supporting documents have to be complete and referenced. A reviewer also looks at whether the entry is treated consistently with earlier periods and with accounting policies, and whether its department, cost center or project code is right. All four checks come before approval in the review checklist of `journal-entry-prep`, a skill from Anthropic's finance plugin on GitHub.